Fatima is a tech lead about to run her team's first real change through a new process with Claude. She is tempted to script everything on day one and lock in every rule. Anthropic's article "The path to an AI-native SDLC" advises a different order.

She should prompt each step by hand, then automate the steps that work reliably. A policy should be written as a skill before it is enforced. A hook is the tool for each rule that has no exceptions; one example from the article is a hook that blocks Claude's Bash deploy commands until a release manager approves. So Fatima prompts each step herself, watches which ones hold up, and automates those. Her team's review policy becomes a skill first, and rules without exceptions get hooks.